A marketing analyst's Claude Code plugin builds a chart and a slide deck. Claude's final message always claims success, but he wants the actual output judged.

In `claude plugin eval` (Claude Code v2.1.269 or later), he sets a grader's `target` (for `regex`) or `focus` (for `llm`) to `{ source: file, path: <path> }`. The grader then sees the contents of that one workspace file after the run.

```markdown
---
type: llm
focus: { source: file, path: chart.png }
---
The chart has labeled axes and one bar per quarter.
```

An `llm` judge, the model that scores the rubric, sees PNG, JPEG, GIF, and WebP files as images, so the chart can be graded directly. The judge refuses other binary files such as `.pptx` or PDF. For the deck, he has to render it to an image or write it out as text and grade that file.